**Channels Claude can search**, the Claude Tag setting for workspace search in Slack, has two limits that neither of its values changes. Private channels aren't added to workspace search under **All public channels** or under **Only channels Claude is in**. And in a channel that includes a Slack guest, workspace search is unavailable whichever value applies. To have Claude search, ask from a channel without guests.